A ski resort's operations agent updates lift schedules and drafts snow reports in the same session. The developer's phone alert for pending approvals fires only when the session reports that it has gone idle. One morning a schedule change sat unapproved for an hour and no alert went out, because the agent stayed busy with reports.

The session runs on Claude Managed Agents (beta) with async tools. In that kind of session, the agent's other work can continue while one call waits for confirmation, so the `session.status_idle` event might never come. The alert should trigger on the tool-use event itself: `agent.tool_use`, `agent.mcp_tool_use` or `agent.custom_tool_use`. When one arrives with `evaluated_permission` set to `"ask"`, answer it with a `user.tool_confirmation` event whose `tool_use_id` is that event's ID and whose `result` is `"allow"` or `"deny"`.